A marketing operations specialist at a software company is writing an internal guide. For each place the company advertises or measures traffic, she wants the exact tool name that the team will see.

The Claude marketplace plugin Adspirer Marketing Analytics & Attribution lists eight ad-platform tools:

```
google_ads_analytics
bing_ads_analytics
meta_ads_analytics
tiktok_ads_analytics
linkedin_ads_analytics
amazon_ads_analytics
walmart_ads_analytics
chatgpt_ads_analytics
```

It has three more for Google's measurement products:

```
google_analytics
google_search_console
google_tag_manager
```

All eight ad-platform names end in `_ads_analytics`, while the measurement tools carry the product's name alone. Her guide should keep `google_ads_analytics`, for Google Ads, separate from `google_analytics`, for Google Analytics (GA4). Microsoft Advertising appears under the Bing name as `bing_ads_analytics`. The plugin as a whole is read-only.